To keep his assistant's answers short, a developer at a travel agency plans to set a tiny output limit in his Python chatbot. With `claude-haiku-5-5`, that limit covers more than the visible answer. This model thinks adaptively unless told otherwise, and `max_tokens` caps the thinking plus the reply, so the value has to leave room for both. The Python Model Context Protocol (MCP) client tutorial (docs version 2026-07-28) uses this model and sets its constants at the top of `client.py`:

```python
ANTHROPIC_MODEL = "claude-haiku-5-5"
MAX_TOKENS = 10000
MAX_TOOL_TURNS = 10
```

He can start from these values: 10000 tokens shared between thinking and the reply, and `MAX_TOOL_TURNS` set to 10. If he lowers `MAX_TOKENS`, he should remember that `claude-haiku-5-5` spends thinking tokens from the same allowance.